**`claude_project_document_viewed`**

`claude_project_document_viewed` (object `ClaudeProjectDocumentViewed`) is an activity type in Claude's Compliance API feed, `GET /v1/compliance/activities`. It records that a document in a Claude project was viewed. The required `claude_project_document_id` is the tagged (prefixed) ID of the viewed document, such as "claude_proj_doc_01HX...", and the required `claude_project_id` identifies the project. A `filename` field is optional and may be null.

```
GET /v1/compliance/activities?activity_types[]=claude_project_document_viewed
```